**Q: Our company routes Claude Code through a Claude apps gateway. I put my claude.ai Project's UUID in `attributionProject`, so my usage should be broken out by Project in the reports, right?**

No. Usage reports can't show Claude apps gateway usage by claude.ai Project.

The key has a different use on a gateway. If your administrator set `admin.billing_group_tag`, you can set `attributionProject` to one of your identity provider (IdP) groups, and your spend is logged under that billing group. With a group named `platform-team`, for example, your settings file would contain:

```json
{
  "attributionProject": "platform-team"
}
```

This requires v2.1.327 or later on both the gateway and your machine. Ask your administrator whether `admin.billing_group_tag` is set before relying on it.